**`toolRunner()` and its relatives outside Python**

`toolRunner()` names the Claude SDK tool runner, the beta-namespace helper that executes an agent's tool loop automatically, in three languages. C# capitalizes the method as `ToolRunner()`, and Go calls it `NewToolRunner()`. The path from the client object also follows each language's style:

| SDK | Call |
|---|---|
| TypeScript | `client.beta.messages.toolRunner()` |
| PHP | `$client->beta->messages->toolRunner()` |
| Java | `client.beta().messages().toolRunner()` |
| C# | `client.Beta.Messages.ToolRunner()` |
| Go | `client.Beta.Messages.NewToolRunner()` |